If every bash call fails in a Claude Managed Agents session running inside an NVIDIA OpenShell sandbox, check whether a policy edit took write access away from `/dev/ptmx` or `/dev/pts`. The OpenShell quickstart in `anthropics/claude-quickstarts` requires both paths to remain writable. The mistake is one to watch for when adapting the policy for your own agent, because the filesystem paths that agent needs are granted by adding them to the `read_only` or `read_write` list in `policy.yaml`.